**Reserving sandbox exclusions for admins in Claude Code**

An organization may want its admins alone to decide which commands are left out of the Claude Code sandbox, so that other users cannot add exclusions of their own. The December 10, 2026 release, version 2.1.345, made that possible through managed settings. The name of the setting that limits exclusions to admins is `sandbox.allowManagedExcludedCommandsOnly`.